**Q: My cron job calls `agents.create()` at the top, then starts a Claude Managed Agents session. It works fine. Why did my reviewer flag it?**

That is a known anti-pattern. The agent is meant to be a persistent configuration, and creating one on every script run, request or cron tick has three costs: orphaned agent objects accumulate, each invocation pays the create latency, and the versioning model is defeated. Hoist `agents.create()` into one-time setup and persist the agent ID. The cron job then only starts sessions, as in this Python SDK (beta) example:

```python
import os

session = client.beta.sessions.create(
    agent=os.environ["AGENT_ID"],  # saved during one-time setup
    environment_id=os.environ["ENVIRONMENT_ID"],
)
```

The same fix applies to any function called per request.